A podcast platform generates episode summaries in bulk with Claude. After one run, 40 episodes have no summary, and the developer is about to add extra logging around the submission code to find out why.

The explanation is likely already in the results from the Message Batches API. A request that hits an error gets the result type `errored`, which means no message was created for it. Causes include invalid requests and internal server errors. The details sit in `result.error`, which follows the API's standard error shape. With the Python SDK, the developer can print them for each failed episode:

```python
for result in client.messages.batches.results(batch_id):
    if result.result.type == "errored":
        print(result.custom_id, result.result.error.error.type)
```

Here `custom_id` is the identifier the developer gave each request. Any of the 40 that show as `errored` add nothing to the bill, since errored requests aren't charged.